A person on a call with a Zeeg AI phone agent is told two things at the start: the caller is an AI, and the call is being recorded and transcribed. This claim comes from the Claude marketplace listing for the Zeeg plugin, which says that the opening notice applies to every Zeeg voice agent call.